**Case history: how a harness fix became dead weight**

An agent harness is the loop, tools, context management and guardrails around a model, and it encodes assumptions about what the model can't do alone. Anthropic's agent harness design article of April 2, 2026 recounts how one such assumption expired in an agent that Anthropic built for long-horizon tasks.

1. **The problem, with Sonnet 4.5.** The model would wrap up prematurely as it sensed the context limit approaching, a behavior that the article calls "context anxiety."
2. **The fix.** Anthropic added resets that cleared the context window.
3. **The change, with Opus 4.5.** The behavior was gone.
4. **The result.** The resets built to compensate had become dead weight in the harness.

From this pattern the article argues that assumptions about what Claude can't do need re-testing with each step change in its capability. Dead weight should be removed because it can bottleneck Claude's performance, and an application's structure and boundaries should be pruned over time by asking "what can I stop doing?"

Boundaries around tools are open to the same review. The article says that the choice to promote an action into its own dedicated tool should be continually re-evaluated, and it cites Claude Code's auto-mode, then in research mode. Auto-mode puts a security boundary around the bash tool: a second Claude reads each command string and judges its safety. That can reduce the need for dedicated tools, with two qualifications from the article. The pattern should be used only for tasks where users trust the general direction, and certain high-stakes actions can still justify a dedicated tool.